Priya, a backend developer, ships a support chatbot and checks each prompt change by pasting five questions into it and reading the answers. She wants a structured way to learn how to test model output, both ahead of release and once customers are using the bot.

Claude Academy, at academy.claude.com, offers a course on this subject called "Introduction to evals". An eval, short for evaluation, is a test of how well a model performs a task. The course is organized in three parts: "Before launch", "After launch", and "Quiz and next steps".

That layout follows Priya's two concerns in order. "Before launch" is the part for the period when she is still building, and "After launch" is the part for a bot that is already live. "Quiz and next steps" closes the course. She finds it under Courses on academy.claude.com.